Discernment is one of the four dimensions of the 4D Framework, together with Delegation, Description and Diligence. In Claude Academy's course AI Fluency for Small Businesses, learners practice it on an AI automation by testing iteratively with real examples. The course gives a specific reason for this approach: real-world testing reveals gaps that the written descriptions of the automation miss.